**Which element shows words in a Claude Code mod?**

The answer depends on who does the formatting and what the words are. If the mod decides the look itself, making one string bold and another red, the element is `Text`. If the content arrives with its formatting already written in, such as release notes with a heading and a list, `Markdown` fits. A web address belongs in `Link`. Among the elements a Claude Code mod draws its interface from, these three make up the group for showing text.